**Q: I want to bill runner costs back to whoever started the Claude Code session. What does the `spawn-runner` hook know about them? Can I just log the email?**

Use the account ID and keep the email out of logs. In self-hosted environments (public beta on Team and Enterprise plans), the hook that boots on-demand runners receives:

- `CLAUDE_RUNNER_ACCOUNT_ID`, the tagged ID of the account that enqueued the session, for per-account routing, quota or chargeback. It is empty when unavailable.
- `CLAUDE_RUNNER_ACCOUNT_EMAIL`, that account's email, which is personally identifiable information and should not be logged. It is empty when unavailable.
- `CLAUDE_RUNNER_CORRELATION_ID`, the ID supplied at session create, for mapping the work order to the creating request. It is empty when the session has none.
- `CLAUDE_RUNNER_POOL_ID`, the `ccpool_...` ID of the environment to join.